"We needed a system that could produce structured PowerPoint and Excel output at institutional quality, not a generic approximation of it," said Strib Walker, Head of Product at the finance AI company Rogo. The need follows from the end product, nearly always a deck or a financial model. Getting there typically begins with user guidance plus raw inputs (financials, documents, a banker brief, other data room materials), continues with in-platform research, data substantiated from those inputs, and backups built beside the core narrative, and ends with a deck shelled out and filled in. Walker gave this as a typical workflow in Felix, Rogo's agent orchestrator.